For an agent to find uploaded data at a known path such as `/data.csv`, the file can be mounted as its Claude Managed Agents session (beta) is created. Ruby code describes the mount with a small hash that marks the entry as a file, gives the uploaded file's ID and states the path. This hash is a file resource, and it goes into the `resources:` argument of `client.beta.sessions.create`.

```ruby
require "pathname"

file = client.beta.files.upload(file: Pathname("data.csv"))
csv_resource = {type: "file", file_id: file.id, mount_path: "/data.csv"}

session = client.beta.sessions.create(
  agent: agent.id,
  environment_id: environment.id,
  async_tools: {type: "enabled"},
  resources: [csv_resource]
)
```